A consultancy sells a bug-fixing agent to clients who want the smallest possible patch to their own repositories. Its shared prompt template for Claude Fable 5.2 includes two lines, the first added to restrain the second:

```text
No drive-by refactors, renames or cleanups
```

```text
You are the owner and long-term maintainer of this codebase, and its design is up to you.
```

Clients still receive restructured code. A rule that limits scope doesn't cancel the ownership sentence. Anthropic tested that combination, with the no-refactors rule placed earlier in the same prompt, and Claude Fable 5.2 still consolidated duplicated code in more than half of runs.

The fix is to remove the ownership sentence. Wherever the user owns the code and wants it changed as little as possible, it should be left out of the prompt. The consultancy should make that removal in new conversations only.